**I heard Claude's enterprise search is on by default for Team plans, so why can't my colleagues use it yet?**

Being on by default is only half of it. The enterprise search project ("Ask Your Org"), which searches across your company's connected tools, is enabled by default within Admin settings for every Team and Enterprise plan organization. Other members still can't use it until an Owner finishes the initial setup. The Owner also decides which apps are connected to the project. After that, one step remains for each person: every user has to authenticate with the connected apps before using them.